A user with a long video may want its best parts, highlights, funniest moments or strongest hooks located and made into vertical Shorts, Reels or TikToks, without choosing the moments personally. The VideoDB plugin in the Claude marketplace covers that case with a skill that does the picking for them. Its name is `vertical-shorts-and-reels`.